Refreshing a 5-minute prompt cache without any reported output tokens worked on Claude Fable 5.1 each time the refresh request got an answer, according to Anthropic's triage runs on August 26, 2026. A previous round on August 23 had allowed one token, with `max_tokens: 1`, and its per-session costs for the 20-issue schedules came within 6% of the later ones. The zero-output version was a keep-alive request sent on the unchanged prefix with `max_tokens: 0`.